`.claude/commands/link-review.md` is a command file in the anthropics/claude-cookbooks GitHub repository, the home of the Claude Cookbooks, which provide code and guides for developers building with Claude. The file's frontmatter, the metadata block at its top, states its job in one line:

```
description: Review links in changed files for quality and security issues
```

The body of the file contains instructions for Claude on which link problems to look for and how to report them on a pull request.